**Q: Would `traces.max_content_bytes` also be how I resize the content that a Console destination exports?**

That setting belongs to the Anthropic SDK. For a Claude API OpenTelemetry destination, you change the span content limit in the Claude Console when you add the destination:

1. Set **Span content** to **Full content**, the mode that includes model prompts and responses.
2. In the **Traces** section, open **Advanced**.
3. Set **Maximum content size in MB**.

The default limit is 0.75 MB per span. If you select a partner platform as the **Provider**, the Console sets a limit that the platform accepts. Raise the value when your platform accepts larger payloads, and lower it when the platform or a proxy rejects large requests.